Turn on the Compliance API first and create the Admin API key second. That sequence exists because an Admin API key created earlier is unable to read the Compliance API Activity Feed. A Compliance Access Key is the other credential that can read the feed. With the Compliance API on and either suitable key in hand, an organization can see when Anthropic personnel viewed its covered content, which is what Access Transparency events report.